**Can I pass a setting to `/imessage:configure` to change my iMessage setup, like a flag or a phone number?**

No. In the iMessage plugin for Claude Code, `/imessage:configure` only shows status. You can invoke it yourself, since it is marked `user-invocable: true`, but any arguments you pass go unused. Its allowed tools are limited to reading files and listing paths:

```yaml
user-invocable: true
allowed-tools:
  - Read
  - Bash(ls *)
```

Those two tools are enough for it to test whether `~/Library/Messages/chat.db` is reachable and to read the access policy file. Changes to who can reach the assistant go through a different command, `/imessage:access`, which the configure skill suggests when a change is needed.